Workload Identity Federation for the Claude API works as a token exchange. The workload hands Anthropic a JWT that its own identity provider has signed. Anthropic checks that JWT against the trust rules you set up in the Claude Console. When validation succeeds, the workload receives a short-lived Anthropic access token, and that token is bound to a service account, a non-human identity in your Anthropic organization.